An agency builds Claude API chatbots for a dozen retail clients, with one workspace per client. Each time a contract changes, someone edits that client's throughput ceiling by hand and copies the number into an internal dashboard, which drifts out of date within days.

The Rate Limits API removes the manual steps. It lets code read the organization's current rate limits, read the current rate limits of workspaces, and set workspace rate limits. The dashboard can pull live values, and the agency's contract tooling can apply a client's new ceiling programmatically.

Setting applies to workspace rate limits, and those can't raise the organization's limits. For more capacity overall, the agency uses **Request tier increase** on the **Rate limits** page of the Claude Console. On Claude Platform on AWS, per-workspace rate limit configuration is not available.